**Refusal messages from Claude Code worktree isolation**

Worktree isolation is the set of checks Claude Code runs while a session is isolated in a git worktree, a separate working directory with its own files and branch. When one of the checks blocks a tool call, such as an `Edit` aimed at the main checkout, the refusal reaches Claude as a tool error. That error names the worktree and says how to proceed.